At a games studio, the company-wide engineering allowance drains quickly while the platform team's smaller allowance sits unused, even though platform engineers belong to both groups. Felix, who administers the Claude apps gateway, wants the smaller one spent first.

Both allowances are pooled budgets, monthly limits shared by a whole group. The order in which the gateway tries a developer's pooled budgets comes from `pooled_conflict_rule` in the `admin` block of `gateway.yaml`, available in v2.1.319 or later. The default, `default_order`, tries the largest limit first and takes equal limits in ascending group-name order, which explains the drain. With `priority_list`, the gateway tries the budgets of the groups in `pooled_priority_order` in list order, then the other groups' budgets by group name.

```yaml
admin:
  pooled_conflict_rule: priority_list
  pooled_priority_order: [eng-platform, eng-all]
```

Platform engineers now draw on `eng-platform` first, then `eng-all`, then any other group's budget.